**Q: Surely dropping a stale one-line hint from the history saves tokens? I add it after a tool call and pop it before the next request.**

Popping it is an edit to the history. Claude API prompt caching matches on the prefix, so the cache misses from the position of the removed hint onward. On Claude Opus 5.5 and 5.6, Sonnet 5.5 and 5.6, Fable 5.1 and 5.2, Mythos 5.1 and 5.2, and Haiku 5.5, every later thinking block is invalidated too.

Leave old reminders where they are. To stop paying for them, send each as a `role: "system"` message with `clear_at: "next_user_message"` (beta `mid-conversation-system-clear-at-2026-08-21`, on models and platforms with mid-conversation system messages). After its one turn, it costs no input tokens and remains in the transcript.